**I have twenty questions to ask Claude about one lease agreement, each in a separate API call. What's the tidy way to do this in Python?**

Use the Files API. Upload the lease a single time, keep the returned ID, and name it as `file_id` in a content block of every Messages API request:

```python
import anthropic
from pathlib import Path

client = anthropic.Anthropic()
lease = client.files.upload(file=Path("lease.pdf"))

for q in ["When does it end?", "What is the rent?"]:
    response = client.messages.create(
        model="claude-opus-5-6",
        max_tokens=16000,
        messages=[{"role": "user", "content": [
            {"type": "text", "text": q},
            {"type": "document", "source": {"type": "file", "file_id": lease.id}},
        ]}],
    )
```

This saves the repeated uploads, but the file's content is still billed as input tokens when messages use it. You need SDK 0.124.0 or later and no beta header. The Files API isn't offered on Amazon Bedrock or Google Vertex AI.